`ExternalKey` objects in the Claude API are CMEK external key configs, and they are scoped to the organization. Workspaces attach to a config. After any workspace references a config, its provider fields become effectively immutable. The reason is decryption: data that has already been encrypted needs the config in order to be decrypted.